**Exact matching of `tags` names and values**

The names in `tags`, which code sends to the Claude Admin API in the project tags beta, identify tag keys. Each name must equal the tag key's `key` exactly, with the same case, so `Team` does not match a key named `team`. Values are compared just as strictly. Text that reads the same but is encoded in two Unicode forms is treated as two separate values.